A customer-owned Amazon S3 bucket that you have just replaced may go on receiving fresh Sealed Safety Data for some time, so neither the bucket nor Anthropic's access to it should be removed at the switch. When the swap from one S3 bucket to another happens in a single save or request, the swap alone doesn't route new data to Anthropic-managed storage. The cause is a delay in Enterprise Frontier Safeguards (beta): neither a bucket change nor a move off EFS applies immediately.